**Q: We run Claude Code self-hosted runners behind an egress proxy that requires authentication. Sessions sometimes get a 502, and I assumed our proxy was producing it. Could it be something else?**

It can be the runner itself. You supply the proxy authorization header value through `--proxy-authorization-command` or `--proxy-authorization-file`. If that source fails, times out after 30 seconds, or yields an empty value, the runner answers that connection with `502 Bad Gateway` and logs the reason. Read the runner's log to find which case occurred, but know its limits: the runner redacts the command's stderr there, and the header value is never logged. This applies to Claude Code self-hosted environments, which run cloud sessions inside your network and are in public beta on Team and Enterprise plans.